"Added repository entry" is the term that defines when repository errors occur in the Claude Tag API (beta, Claude Enterprise organizations only). It means an entry in the request that a current read doesn't show in the same list of the Bundle. Repository errors, `repository_not_available` among them, come from requests that contain such an entry, and their status is `400`.